Three teachers are planning a school science fair. They need somewhere to toss around ideas for themes, a table to track which students signed up for which project, and a way to pass their numbers along to one another. One of them, already a Claude user, asks if any of this can be done without leaving Claude.

Anthropic introduced three products that match those needs: Claude Whiteboards, Claude Sheets, and Claude Data. The announcement, titled "Introducing Claude Whiteboards, Claude Sheets, and Claude Data," put it in one sentence: "Now you can brainstorm on whiteboards, build sheets, and share data directly in Claude."

For the teachers, collecting theme ideas is the brainstorming, the sign-up table is a sheet to build, and passing figures between colleagues is sharing data. By Anthropic's description, each of these activities happens directly in Claude.